**Briefing: Questions and Answers on the Windsor.ai for YouTube & Video Plugin**

*What is it, and who makes it?*
Windsor.ai for YouTube & Video is a Claude marketplace plugin made by Windsor.ai. It supplies YouTube channel analytics inside Claude by way of Windsor.ai, and its tools are built for video.

*Is its access read-only?*
Yes. The marketplace listing describes the plugin as read-only.

*What does its developer tier mean?*
The plugin carries the tier "Verified". That label concerns the developer: verified plugins come from developers whose identity has been verified by Anthropic.

*What does it connect to?*
The plugin includes a connector called Windsor Video, and that connector connects to `mcp.windsor.ai`.

*What can it say about viewers?*
It splits a channel's audience by age, gender, country, device and subscribed status. On the question of where viewers come from, it shows traffic sources as well as the YouTube search terms that lie behind them.

*Is there anything for questions that take several steps?*
The plugin includes `video-analyst`, a YouTube analyst for Windsor.ai that is intended for multi-step work on the user's own YouTube channels. A creator whose views or watch time have fallen could use it to diagnose the drop. A creator planning future videos could use it to find which topics, formats and traffic sources drive growth.